**Q: My sandbox violation report in the TypeScript Agent SDK is full of lines about `/etc/hosts` that I don't care about. Can I quiet those down?**

Yes, with `ignoreViolations` in `SandboxSettings`, the `sandbox` option of `query()`. Its type is `Record<string, string[]>`, it defaults to `undefined`, and it names violations to leave out of the sandbox's violation report. Each key matches part of a command, or is `*` to cover every command. Each value lists text to match in a violation line.

```typescript
options: {
  sandbox: {
    enabled: true,
    ignoreViolations: { "*": ["/etc/hosts"] }
  }
}
```

This entry hides violations that mention `/etc/hosts`, whichever command caused them. Replace `*` with part of a command to narrow the match.